A procurement manager at a consulting firm builds a spreadsheet ranking models by their per-token rates and plans to judge the company's AI coding spend on that column alone. Anthropic's article on Claude Code costs on Google Cloud says that price per token does not give the full picture. According to the article, the most important metric is cost per task. A Claude Code bill is a product of both the tokens that tasks consume and the models that handle them, so the rate covers only one part of it. Cost per task can be monitored and analyzed by tracking usage, which is the second lever in the article's control, track, prove framework. The manager needs usage data next to the price list.